A Python program that should let Amazon Bedrock (`bedrock-runtime`) route its Claude requests to regions with available capacity expresses that choice in the `model` string. For Claude Opus 4.6, first install the SDK with `pip install -U "anthropic[bedrock]<2"`, because the newest version defaults to API version `2026-10-21`, which models numbered 4.6 or lower don't support on Bedrock.

```python
from anthropic import AnthropicBedrock

client = AnthropicBedrock(aws_region="us-west-2")

message = client.messages.create(
    model="global.anthropic.claude-opus-4-6-v1",
    max_tokens=256,
    messages=[{"role": "user", "content": "Name three sorting algorithms."}],
)
```

What selects the global endpoint here is the `global.` prefix in front of the base model ID.